Where you ask Claude for faster output depends on which product you build with. Managed Agents users put `speed: "fast"` in the model object of the agent; Messages API users add that same setting to the request itself, except on Microsoft Foundry, which uses deployments of `-fast` models. Either way, the feature being enabled is fast mode. Check your model and platform first, because some pairings are fully available and others are only in research preview. This Python SDK call uses Claude Opus 5.5:

```python
client = anthropic.Anthropic()

response = client.messages.create(
    model="claude-opus-5-5",
    max_tokens=1024,
    speed="fast",
    messages=[{"role": "user", "content": "Hello"}],
)
```